**Deployment ID for the Canvas connector: location**

The Deployment ID is a required value when a Claude for Education administrator enables the Canvas connector for the Claude LTI integration. It is found in Canvas along this path:

Admin -> Settings -> Apps -> View App Configurations -> Claude LTI Settings Button -> Deployment ID

It is entered in the connector's settings modal together with the Canvas Domain and the Client ID.